In its beta form, structured outputs gave Claude API developers a guarantee that Claude's responses would conform to a schema. Anthropic released the beta on November 14, 2025, and two models supported it that day: Claude Opus 4.1 and Claude Sonnet 4.5. The feature was enabled by including this beta header value with the request:

```
structured-outputs-2025-11-13
```

The date inside the header value, November 13, is one day earlier than the launch date.